**Q: After one test failed in the Claude Code Migration Kit's tinyexpr port, they patched that line and moved on, I assume?**

A: No, they amended the rule. In Run 2 (C to Rust, 2026-06-11), the run notes trace the port bugs to a silent gap in the rulebook that guides translation. The tinyexpr C code uses one sentinel, NULL, for both allocation failure and structural parse errors, and the translation mapped both the same way. A rule amendment was written, and a sweep then found the same pattern in three more places that no test exercises. The notes tally it as "One failing test, one amended rule, four corrected sites" and present it as evidence for the fix-the-rule-not-the-instance loop.